`speed: "fast"` turns on fast mode for applications on Claude Opus 5.5 or Claude Opus 5. Where Claude Opus 5.6 lacks fast mode, such an application can either use Claude Opus 5.5 or run at standard speed. Taking the second route, this Claude Opus 5.5 request:

```json
{
  "model": "claude-opus-5-5",
  "max_tokens": 4096,
  "speed": "fast",
  "messages": [{ "role": "user", "content": "..." }]
}
```

becomes this standard-speed Claude Opus 5.6 request, with the model ID changed and `speed` deleted:

```json
{
  "model": "claude-opus-5-6",
  "max_tokens": 4096,
  "messages": [{ "role": "user", "content": "..." }]
}
```